**Decision Guide: Which Part of the Protocol Introduction Does This Material Belong In?**

This guide applies to the FDA clinical protocol template (`FDA-Clinical-Protocol-Template.md`) used by the clinical-trial-protocol skill in Anthropic's anthropics/healthcare repository. The template is a suggested format for NIH-funded Phase 2 and 3 trials under an Investigational New Drug or Investigational Device Exemption application.

**Does the material define the question and say why the trial is being run?** Place it in 2.1 Study Rationale. Descriptions of the population, the disease, any existing standard of care and the gaps in knowledge or available therapy fit here.

**Is it prior evidence or context?** Place it in 2.2 Background. That covers in vitro or in vivo nonclinical results with potential clinical significance, relevant clinical research, clinical pharmacology studies and any history of human use or exposure, including use in other countries. Important literature and data are discussed here, with the citations listed in Section 11, References. Epidemiological, clinical or public health context, the trial's importance and treatment controversies also belong in 2.2.

**Is it something a participant or society might gain from the study?** Place it in 2.3.2 Known Potential Benefits, whether it is physical, psychological, social, legal or of another kind, and address both immediate and long-range benefits.

**Is it a payment or incidental care?** Do not list it as a benefit. The template says that payment, whether an inducement or compensation for time and inconvenience, is not considered a benefit, and it treats incidental care the same way.

**Does it argue that the trial is justified despite its risks?** Place it in 2.3.3 Assessment of Potential Risks and Benefits. That subsection explains why exposing participants to risk is necessary, summarizes how the design minimized risk, and weighs the risks of participation against the value of the information to be gained.